**Q: Added an ECDSA key to my server after Claude Desktop's DSA key error. How can I tell it works?**

Log in from a terminal on your computer, using PowerShell on Windows:

```bash
ssh <host>
```

Here `<host>` is the connection's **SSH host** value in Claude Desktop. If you included `-p <port>` when you added the key to the server, include the same `-p <port>` in this command. The key works if you're signed in without entering your account's password. After that, quit and reopen Claude Desktop, and keep the DSA key where it is, including in your SSH agent, which may have your only copy.